**Q: Where's the Ask Claude button in Claude for Government? And can we disable it?**

Look at the top of the organization admin view or the tenant view in the Claude for Government admin portal. The **Ask Claude** button appears in both, and it opens the panel where administrators ask Claude about the product and their deployment.

If the button isn't there, contact your Anthropic representative. The same contact handles the second request: an administrator who wants Ask Claude turned off for their agency asks their Anthropic representative to do it.